**Removing only the roles from a Terraform-managed EFS bucket**

To keep your data while ending Anthropic's access to an Amazon S3 bucket used with Enterprise Frontier Safeguards (EFS), a Claude Platform beta, Terraform should take out just the roles and their policies. A correct plan therefore lists nothing except `aws_iam_role` and `aws_iam_role_policy` resources, and you confirm with `yes` only after verifying that. You'll see `-target` warnings along the way, and applying afterward brings the roles back. The command to use is the removal command from the Terraform file's header, run from that file's folder with your original region and setup values.